**Is programmatic tool calling on the Claude API a separate runtime from the code execution tool? I pictured it as its own service.**

It isn't separate. Programmatic tool calling, where Claude's code calls your tools, is built on the code execution infrastructure, uses the same sandbox containers, and requires the code execution tool at `code_execution_20260120` or later. Think of it as sandboxed execution in managed form: Anthropic takes care of container management, code execution and secure tool call communication, inside an opinionated Python environment tuned for Claude.

Sharing containers also means sharing their retention. Container data, including execution artifacts and outputs, is retained for up to 30 days, and the feature is not eligible for zero data retention.